One integration test suite covers every cloud that a concert-ticketing company's support assistant deploys to. It loops over the same nine Claude models everywhere, checking multi-turn chats in which Claude's earlier reasoning is sent back. The engineer wants to know where that loop should be shorter.

Preserved thinking, the feature that determines which returned thinking blocks a model can use, has a reduced model list on three offerings:

- Claude Platform on AWS lists seven: Claude Fable 5.2 and 5.1, Claude Opus 5.6 and 5.5, Claude Sonnet 5.6 and 5.5, and Claude Haiku 5.5.
- Amazon Bedrock (not bedrock-runtime) lists four: Claude Fable 5.1, Claude Opus 5.5, Claude Sonnet 5.5 and Claude Haiku 5.5.
- Microsoft Foundry (hosted on Azure) lists four: Claude Opus 5.5, Claude Sonnet 5.6, Claude Sonnet 5.5 and Claude Haiku 5.5.

The suite should take a per-platform list for these three.